**Traffic that needs no allowlist entry**

Signing in, running inference, discovering models, exporting telemetry, and connecting to MCP servers are things Claude Desktop on third-party (3P) does over its own connections, and none of them requires you to list a host. The sandbox virtual machine's own update checks likewise go ahead whatever the list contains. All of this traffic sits outside the egress allowlist, `allowedEgressHosts`, which applies to Web Fetch and in-sandbox activity such as `curl`. When the agent's shell calls one of the same hosts, such as your gateway, an entry is required.